Volunteers at a genealogy society scan old parish registers, and the society's app uploads the images for Claude to read. The developer wants a "view original" button that pulls a scan back from Anthropic, then notices this field in the upload response:

```json
{
  "downloadable": false
}
```

That value is expected. In Claude's Files API, `downloadable` is `false` for every file you upload yourself. Only files created by skills or the code execution tool can be downloaded. An uploaded scan can still be referenced by its `file_id` in an `image` block of a Messages request, but the button needs a copy kept in the society's own storage. If the app later has the code execution tool produce a chart of births by decade, that generated file is the kind it can download.